`client.Organization.Plugins.InstallationSettings.Update` and `client.Organization.Plugins.InstallationSettings.Remove` in the Anthropic Go SDK both address /v1/organizations/plugins/{plugin_id}/installation_settings/{target}. `Update` sends POST and returns `*anthropic.PluginInstallationSetting`. `Remove` sends DELETE and returns `*anthropic.DeletedPluginInstallationSetting`. In each method the positional string argument is the target, which fills the `{target}` path segment, and not the plugin ID.

```go
client.Organization.Plugins.InstallationSettings.Update(ctx context.Context, target string, params anthropic.OrganizationPluginInstallationSettingUpdateParams) (*anthropic.PluginInstallationSetting, error)
client.Organization.Plugins.InstallationSettings.Remove(ctx context.Context, target string, body anthropic.OrganizationPluginInstallationSettingRemoveParams) (*anthropic.DeletedPluginInstallationSetting, error)
```